**Where do the words and the stop reason live in a fallback-enabled Python stream?**

They come from two different events. Text arrives in `content_block_delta` events: check that `event.delta.type` is `"text_delta"`, then print `delta.text`. The stop reason arrives on `message_delta` as `event.delta.stop_reason`, which is also a good place to report the model you tracked.

Server-side fallback is the Claude Platform beta (header `server-side-fallback-2026-07-01`) that retries a refused request on another model, so the loop follows the model too. Here `stream` comes from `client.beta.messages.create(...)` with `fallbacks="default"` and `stream=True`:

```python
model = None
for event in stream:
    match event.type:
        case "message_start":
            model = event.message.model
        case "content_block_start":
            block = event.content_block
            if block.type == "fallback":
                model = block.to.model
        case "content_block_delta":
            delta = event.delta
            if delta.type == "text_delta":
                print(delta.text, end="", flush=True)
        case "message_delta":
            print(f"\n{model} {event.delta.stop_reason}")
```

If the stop reason is `refusal`, discard the text.